**Three-tier isolation in the Month-End Closer template**

The Month-End Closer managed-agent template, part of Anthropic's anthropics/financial-services repository, classes supporting invoices and vendor statements as untrusted. Its security design is three-tier isolation. The first tier is `ledger-reader`, the second is `rollforward` / Orchestrator, and the third is `poster`. Each tier has its own set of tools and connectors, and `ledger-reader` is the single tier that touches the untrusted documents.